An invoice amount that differs from the listed price of a Claude Pro, Max, or Ultra plan bought on the web can usually be explained by reading the invoice's individual lines. One common cause is a plan change partway through a billing cycle, which is billed at a prorated amount. Another is account credit that reduced what was due. Look for a separate line for the prorated plan change, or one for a credit or applied balance.